Tomás, a bootcamp student, edited `server.mjs` to give his `roll_dice` tool a dice display with a **Roll again** button. When he lists the tools, the reply looks exactly as it did before his changes, and he suspects a typo.

The likely cause is simpler: the quickstart MCP server he launched earlier is still running the old code. After adding an MCP App (interactive UI that an MCP server renders inside a Claude conversation), the Node server has to be restarted to pick up the edits. In the terminal where it runs, he presses `Ctrl+C` to stop it, then starts it again from the `mcp-quickstart` folder:

```bash
node server.mjs
```

It prints `quickstart-server listening on http://localhost:3000/mcp`, the same line as before. To rule out a typo as well, `node --check server.mjs` prints nothing when the file parses.